**Q: I was under the impression that AnythingMCP's finance coverage stops at payment processors like Stripe, and that I'd need something else to hook Claude up to our CRM. True?**

No, on both counts. AnythingMCP, the Claude marketplace plugin that turns business APIs into tools Claude can use, has a payments and finance group that includes Mollie, GoCardless, Adyen, Wise and Stripe, and also Bundesbank and VIES VAT validation. Its listing has a separate group of ready-made connectors for CRM and sales, which includes Pipedrive, Zoho, Close, Attio, Apollo and HubSpot. If your CRM is one of those six, AnythingMCP offers a one-click connector for it.